**Support reply: using Resumable Messages from Java on Amazon Bedrock**

Thanks for describing your setup. You call Claude through the Converse API on Amazon Bedrock (bedrock-runtime), long responses stop in the middle of a tool call, and you asked whether Resumable Messages can help.

Your situation matches what the feature is for. Resumable Messages lets a long turn pause and finish in a later request with a resumption token, and it suits long responses that break off mid-sentence or mid-tool-call, or turns that need more output or time than one request allows. A short response might come back without a token.

The obstacle is Converse. On Amazon Bedrock (bedrock-runtime), the feature is available through InvokeModel only. It also isn't available in AWS GovCloud, on either Amazon Bedrock or Amazon Bedrock (bedrock-runtime). The other places that offer it are the Claude API, Claude Platform on AWS, Microsoft Foundry, and Claude Models on Google Cloud in its Anthropic managed and Google managed forms. It is in beta on all of them.

You mentioned Sonnet: `claude-sonnet-5-6`, `claude-sonnet-5-5` and `claude-sonnet-5` support the feature. So do `claude-haiku-5-5`; `claude-opus-5-6`, `claude-opus-5-5`, `claude-opus-5` and `claude-opus-4-8`; `claude-fable-5-2`, `claude-fable-5-1` and `claude-fable-5`; and `claude-mythos-5-2`, `claude-mythos-5-1` and `claude-mythos-5`.

In the Anthropic Java SDK, the helper for automatic resuming is `BetaAutoResumeInterceptor`. You pass it when you create the client, with a limit on the resuming requests of each turn, and it applies to requests through `client.beta().messages()`. On a cloud platform you use that platform's credentials, and cloud platforms have their own resumption rules, some of which prevent a lost token or a higher cost, so review them before you switch.